**What a request to a retired Claude model gets back**

*I'm writing alerting rules for our Claude API integration. If we miss a model's retirement date, what error should I expect to see?*

Expect failed requests. Retired is the final lifecycle state of a Claude model, and a model in that state is no longer available for use. On the Claude API, a Messages API request that names a retired model comes back as a 404 with the error type `not_found_error`.

For example, `claude-opus-4-1-20250805` was retired on August 5, 2026, so a Messages API call to it on the Claude API produces that 404. A deprecated model is different: it still functions until retirement. The way to avoid the error is to switch to the recommended replacement, or another active model, before the retirement date.